"Can we email the sign-up link to our whole customer list on Monday?" asks the marketing lead at a company whose tool drafts insurance claim letters. The engineers finished letting customers connect their own Claude accounts for payment only yesterday.

Not yet. A Linked billing app on Claude Platform (in beta) begins life in testing, and at that stage only the test users you name can link their organizations to it. Opening it to any eligible customer takes two actions from you, proving your domain and publishing the app, followed by a review from Anthropic. One exception applies: when Anthropic invoices your organization for its API usage, the app skips the review. The team should hold the email until the app shows **Active** on the OAuth apps page in the Claude Console, and let named test users try it in the meantime.